**Do I have to hand-write the Claude tool loop?**

*Every Claude project I've built has the same `while` loop: check for `tool_use`, run the function, package the results, call the Messages API again. I assumed there was no way around it. Am I wrong?*

For most use cases you can drop that loop and use the SDK's tool runner. The tool runner handles tool execution automatically and takes much less code than the manual version. It manages the cycle of responses whose `stop_reason` is `tool_use` (the value that means Claude is calling a tool), formats the tool results, and handles retries. One limit to know before switching: the tool runner doesn't support async tools, which need an async tool loop.